After an afternoon of back-and-forth planning with Claude Code, a data engineer has a written spec and a rough mockup for a reporting page. She wonders whether to start building in the same long conversation. Thariq Shihipar, a member of technical staff at Anthropic, does not. In his July 6, 2026 article "A field guide to Claude Fable 5: Finding your unknowns," he says that once he is satisfied with his plan, he makes a new session and passes any artifacts into the prompt. His example is handing over a spec file and a prototype and asking an agent to implement them. The benefit he names is twofold: Claude gets a fresh context window, and it still has all of the information compiled during planning. The engineer would open a new session and supply her spec and mockup.